**Finance put a spend limit on one of our Claude Enterprise groups. We plan to delete that group via the Admin API. Does the cap stay on those people?**

It doesn't. After `DELETE /v1/organizations/rbac_groups/{rbac_group_id}`, the group's spend limit stops applying to its former members. They also lose the permissions that came from the roles attached to the group, though they stay in their organizations. The call needs `write:rbac_groups` and responds with the group's ID and a deletion type:

```json
{
  "id": "rbac_group_01UvWxYzAbCdEfGhIjKlMn",
  "type": "rbac_group_deleted"
}
```

If the group has `source_type: "scim"`, meaning your identity provider provisioned it, the delete is refused with a 400.